**Q: I'm building my first agent with the Claude Agent SDK. Is there a way to run my own code at the moment the agent does something, like calling a tool?**

Yes, that is what hooks are for. In the Claude Agent SDK, a hook is a callback function that runs your code in response to an agent event. A tool being called is one such event, and execution stopping is another. Because your function runs at these key execution points, hooks let you intercept what the agent is doing and customize its behavior. A hook on the `PreToolUse` event, for example, runs before a tool call, which is the point at which your code can inspect the call and block it.